A museum's audio-guide team is adding footnotes to a chat screen, and the front-end engineer needs to know what data each footnote will have. The backend sends exhibit notes to the Claude Messages API as `search_result` blocks, meaning text with a source and title, and enables citations.

Every citation of such a block has `type` equal to `"search_result_location"` and six further fields:

```json
{
  "type": "search_result_location",
  "cited_text": "The vase was fired in a wood kiln.",
  "source": "kb://exhibit-12",
  "title": "Gallery 3 Ceramics",
  "search_result_index": 0,
  "start_block_index": 0,
  "end_block_index": 1
}
```

For display, `source` and `title` label the footnote and `cited_text` gives the passage. For lookup, `search_result_index` says which search result in the request was cited, and `start_block_index` with `end_block_index` marks the range of text blocks inside it. The fixed `type` value lets the engineer recognize these citations in code.